Planning a migration away from a Claude model starts with two questions: where the model stands in its lifecycle, and what commitment has been made about its retirement. A team still running Claude Sonnet 5.5, a legacy model that remains available, would need both answers. Claude Platform gathers them for all Claude models at https://platform.claude.com/docs/en/about-claude/model-deprecations, the page titled "Model deprecations".